**I'm new to this. I have my Zoom OAuth tokens in hand, so how do I actually get them to the Zoom plugin in Claude Code?**

Export them as environment variables. The MCP connectors bundled with the Zoom plugin, a partner-built plugin in Anthropic's knowledge-work-plugins repository, get their tokens this way:

```bash
export ZOOM_MCP_ACCESS_TOKEN="YOUR_ACCESS_TOKEN"
export ZOOM_DOCS_MCP_ACCESS_TOKEN="YOUR_DOCS_ACCESS_TOKEN"
```

The first variable serves the main Zoom MCP connector, and the second serves the dedicated Zoom Docs MCP connector. Once the values are exported, restart Claude Code or re-enable the plugin, so that the bundled MCP server restarts with the token.